**Counting visual tokens for a Claude API image**

Visual tokens are the cost of an image in the Claude API: the width divided by 28 and rounded up, times the height divided by 28 and rounded up.

```python
import math

visual_tokens = math.ceil(width / 28) * math.ceil(height / 28)
```

An 800x600 image costs 29 × 22 = 638. The count is capped at 4784 on Claude 4.7 and later models and at 1568 on all other models. For most photos and screenshots that need resizing, this cap sets the resized dimensions, and the long-edge limit does not.